A university's IT office posts notices to staff inside Claude Desktop, and Marcus in communications wants the school crest next to them so that people recognize who is speaking.

The setting that fits is `deploymentLogo`, which Claude Desktop v5.11492.0 (2026-11-12) added for third-party (3P) deployments, those that use the organization's own model provider. It shows the organization's logo beside the organization announcement. The value is a PNG image pasted as a base64 `data:` URI, so Marcus hands the administrator the crest as a PNG, and the administrator encodes it as base64 and pastes the resulting URI as the setting's value.

The release came with a warning about timing: update all devices before putting `deploymentLogo` in a device profile. The IT office finishes the update rollout first and adds the key afterwards.